To investigate a flagged exchange, an engineer at a spreadsheet-automation product wants to replay it from the stored copy, including its MCP server connection and an attached PDF.

That copy suits reading better than replaying. In Enterprise Frontier Safeguards (beta), it is a Transcript: a JSON object with one message's prompt and Claude's response. The Safety Case file, Anthropic's request to investigate, gives its location in `object_key`. The `request` and `response` fields use the Messages API's format, and `response` can be `null`. Inside `request` is the `metadata` parameter that the product sent, which holds `user_id`.

A Transcript isn't an exact copy. Anthropic redacts MCP server tokens and removes thinking blocks, and an image or a document can show up as a placeholder. The engineer should expect no usable token and possibly no PDF.